An Enterprise organization that wants to understand the way SCIM sync operates, and not only how to configure SCIM provisioning, has a dedicated explanation in the Claude Help Center. It is written for Enterprise organizations and is filed with the identity management articles on single sign-on (SSO), provisioning, and directory sync. The explanation is titled "How SCIM sync works for Enterprise organizations".